The administrator of an architecture firm's Claude organization is asked by a curious partner whether the activity history shows only what the firm's own staff did, or also anything done from Anthropic's side.

The Claude Compliance API has an activity type for this. In the feed at `GET /v1/compliance/activities`, `anthropic_access` records that an Anthropic employee accessed customer data under a permitted access reason. The administrator can ask for only those entries with the `activity_types[]` filter:

```
GET /v1/compliance/activities?activity_types[]=anthropic_access
```

The response `data` schema lists the additional fields this type returns. Because a page may be short while more results remain, she keeps paging until `has_more` is `false`.